Claude Opus 4.8 and Claude Opus 4.7 were both trained on data up until January 2026. The two versions therefore have one knowledge cutoff in common, a knowledge cutoff being the date where a model's training data ends. Either model may be unaware of events or information that occurred after January 2026, and may not have accurate information about more recent events.